**Briefing: data sources and limits of the tax-prep skill**

*Subject.* Tax-prep, a skill in the small-business plugin by Anthropic (GitHub repository anthropics/knowledge-work-plugins), which closes a business's books and then prepares tax materials from them.

*Required connection.* A ledger is needed, and any connected one among MYOB, NetSuite, QuickBooks, Xero and Zoho Books will do. If there is none, Claude is instructed to request two files before it begins: a P&L (profit and loss) export and a payment export broken down by payee.

*Optional connections.* Gusto, PayPal and Stripe supply data when they are connected, with CSV upload as the alternative. Expensify, when connected, is read-only and has one job, which is to surface the expenses that have no receipt attached. Their total and count go alongside the estimate. The skill's argument is that an unsubstantiated deduction is the item the accountant will ask about first, and that it is cheaper to find now than in April.

*Geographic limit.* The tax math is US federal only. Before Step 1, the book-closing step, Claude is told to read `Country` from the `## Business context` block. If the business is outside the US, the instruction is to say so in one line, run Step 1 so that the books get closed, and give the owner the closed-books packet for their accountant in place of a US estimate or 1099 list. The US calculation is not run.

*Status of the output.* Everything produced is preparation for a CPA (the owner's accountant) to review. It is never tax advice, and nothing is filed. Each deliverable is to begin with "Prepared for review by your accountant — not tax advice."